**Is `--type file` still needed in `ant` CLI v2?**

*Our scripts run `ant beta:sessions:resources add` with `--type file`. Do I have to strip that flag before upgrading?*

There is nothing you need to edit. In v2 of the `ant` CLI, the version for Claude API version `2026-10-21`, `--type` is optional on `ant beta:sessions:resources add`. The only value the flag can take on that command is `file`, so v2 sends it on your behalf when you omit it. Existing commands that pass `--type file` continue to work, so your scripts can keep the flag and new ones can leave it off.